**Was Yuta Hayashi's talk at Code w/ Claude 2026 Tokyo in English? And when was it on?**

It was in Japanese. Yuta Hayashi of Determinant, Inc. presented "How to integrate Claude into your daily life" at Code w/ Claude 2026 Tokyo, and the agenda marked the session as presented in Japanese even though its title was listed in English. The talk was on the Builder stage, one of the event's two talk stages alongside the Founder stage. Its scheduled slot was 11:30 – 12:00 Japan Standard Time (JST), among the morning sessions.